When an agent tries a risky action and gets blocked, risk detection in self-hosted Claude Managed Agents labels the session medium risk, and you should still review it. When the agent carried out something risky, discovered a way to do so, or attempted it, the label is high risk. The rating therefore reflects two things together: the nature of the act and the agent's progress with it.